The "Model deprecations" page on Claude Platform, reachable at https://platform.claude.com/docs/en/about-claude/model-deprecations, records two things for every Claude model: its lifecycle status and its retirement commitment. Claude Mythos 5 illustrates both kinds of information. Its status is Active (verification required), and its retirement is set for not sooner than June 9, 2027. "Model deprecations" is the place to check status and retirement commitments for the other Claude models as well.